Voice calls in Claude Code let you talk to Claude during a session. Claude replies out loud and hands your requests on to the session. Permission prompts and plan approvals continue to show up on screen, where you answer them. The feature is in beta for Pro, Max, Ultra, and Team plans, and it is available on the web, in Claude Desktop, and on Claude Mobile for iOS and Android.